To see how a reported quarter differed from what a financial model expected, each line item is set out with its prior estimate, the actual figure, the delta between them and notes. The items compared are revenue, gross margin, operating expenses, EBITDA, earnings per share (EPS) and two rows left open for key metrics. Where segment detail applies, every segment's revenue and margin is updated too, and shifts in segment mix are noted. Claude is given these post-earnings instructions by the model-update skill, found in Anthropic's GitHub repository anthropics/financial-services.